Marking the system block, the latest user turn, and the user turn before that gives a Claude API request three points for prompt caching. Claude Code's Claude API skill produced exactly this arrangement on the code Anthropic used for its cost measurements. Markers positioned deliberately like this are called explicit cache breakpoints. Developers who would rather skip the placement work have a second option, automatic caching, which sets the breakpoints on their behalf.